# Frequently asked questions about Claude's MCP connector

**Do I have to write my own MCP client to give Claude MCP tools?**
No. The Model Context Protocol (MCP) connector, a beta feature of Claude Platform, lets a Messages API request reach remote MCP servers directly. You describe the server in the request, and no separate client needs to be implemented.

**Does it cover everything in the MCP specification?**
It does not. Tool calls are the one part of the specification's feature set that the connector currently supports. An integration that depends on any other part of MCP cannot get that part through the connector.

**My server runs as a local process over STDIO. Will it work?**
A local STDIO server cannot be connected directly. The connector needs a server that is publicly exposed through HTTP.

**Which HTTP transport should the server speak?**
Either of two works: Streamable HTTP or SSE.

**Where can I use the feature?**
Four platforms offer it, each with beta status: the Claude API, Claude Platform on AWS, Claude Models on Google Cloud (Anthropic managed) and Microsoft Foundry.

**How is data retained?**
Data is retained according to standard policy. The MCP connector is not eligible for zero data retention (ZDR).